**How to join a meeting with Zoom Meeting SDK Web Component View**

Component View embeds a Zoom meeting inside an element of a web page. These steps follow the `zoom-meeting-sdk-web-component-view` skill in the partner-built Zoom plugin of Anthropic's `knowledge-work-plugins` repository.

First, install the package from NPM:

```bash
npm install @zoom/meetingsdk --save
```

Then work through four steps:

1. Create the client with `ZoomMtgEmbedded.createClient()`. Do this once, not on every render.
2. Get the container element that will hold the meeting UI.
3. Await `client.init()`, passing the container as `zoomAppRoot`. This `HTMLElement` is the only required option of `init()`.
4. Await `client.join()` with the signature, SDK key, meeting number, user name, password and user email.

```javascript
import ZoomMtgEmbedded from '@zoom/meetingsdk/embedded';

const client = ZoomMtgEmbedded.createClient();

async function joinMeeting() {
  try {
    const meetingSDKElement = document.getElementById('meetingSDKElement');

    await client.init({
      zoomAppRoot: meetingSDKElement,
    });

    await client.join({
      signature: signature,
      sdkKey: sdkKey,
      meetingNumber: meetingNumber,
      userName: userName,
      password: password,  // lowercase!
      userEmail: userEmail,
    });

    console.log('Joined successfully!');
  } catch (error) {
    console.error('Failed to join:', error);
  }
}
```

Three details in this code are easy to miss. The package is installed as `@zoom/meetingsdk`, while the import path ends in `/embedded`. The `createClient()` call sits outside `joinMeeting()`, which keeps client creation separate from joining. The meeting password goes under the key `password`, written entirely in lowercase letters.

Both awaited calls sit inside one try/catch block, so a failure in either initialization or joining reaches the same `console.error` line. The `signature` value is the SDK JWT, which comes from the backend.